Two Anthropic workspaces can report different model names for a rate-limit entry, since each workspace's list covers only the models it has access to. The names, which include aliases, identify the models that the entry's limits apply to. Entries whose `group.type` is anything other than `"model_group"` report `null` instead. In Terraform, this list is the `models` attribute of each entry in `items` of the `anthropic_workspace_rate_limits` data source.